A report that the derivation does not go through, or that the target looks implausible, is itself a result for the judge to act on. It can come from a worker deliberately denied the proofs and the judge's sketch, given just the missing statement and the bare statements of cited entries. That worker's two jobs are to confirm independently that the statement completes the [GOAL] and to open with a move no listed attempt tried. The math-proof plugin's `/math-proof:siege` skill requires this query once the same missing statement has been attacked in two earlier rounds.